**I'm an Organization Admin. How do I delete the no-PHI confirmation from our org myself?**

You can't, even as an admin. The no-PHI record is what Anthropic keeps after you confirm in the Verification Portal that an organization doesn't process protected health information (PHI), and only Anthropic support can remove it. You reach support through https://support.claude.com/en/articles/9015913-how-to-get-support.

Weigh the consequences before you ask. On Claude Platform, accepting the terms for Enterprise Frontier Safeguards (EFS, in beta) gives access only to organizations that don't process PHI. Removing the record can end your organization's access to EFS, and it can make the organization's API requests fail.